Keeping one voice character consistent across several video segments currently has a single solution in QuickDesign, per the QuickDesign skill: the `--reference-audio` flag of Seedance R2V, the reference-to-video model. For this reason the skill, found in the anthropics/claude-plugins-community repository, warns against swapping in Sora 2 (`sora2-i2v`) by default on multi-segment UGC (user-generated content) work. Sora 2 produces a new voice on every call, and the speaker's voice would drift from cut to cut.